On the `multiagent_20261001` type in Claude Managed Agents (beta), `workflows` defaults to enabled, which gives the agent the ability to start dynamic workflow runs. The default applies in these cases:

- The agent is created without `workflows` or with `workflows: null`.
- The agent is switched to this type without `workflows` or with `workflows: null`.
- An update sends `workflows: null`.

Even when the enabled default is what the agent needs, the recommendation is to write the setting out in the configuration.